**A sudden jump in November**

A publisher's anomaly alert fires because calls from Cowork to connected tools appear to leap on November 9, 2026. Nobody launched a rollout that week. Many of the publisher's Cowork sessions are cloud sessions, which run in Anthropic-managed environments instead of on the user's machine.

The alert watches `connectors_used_count` in Claude Enterprise Analytics API user activity. That field counts successful connector calls made in cloud sessions, but for dates before November 9, 2026, it leaves out most of them. This holds in both `cowork_metrics` and `chat_cowork_unified_metrics.sessions`. Earlier dates are not restated, so the count rises that day with no change in use.

Restart the alert's baseline on November 9 and do not compare totals across that date. The most recent available day can also be low until the next day's data arrives, so treat it as provisional.